**Provider profile: `foundry` (Microsoft Foundry) for self-hosted Claude Managed Agents**

Setting `inference.provider` to `foundry` makes Microsoft Foundry answer the model calls of a self-hosted Claude Managed Agents server.

*Web access.* Once web tools are turned on, agents on `foundry` can use both `web_search` and `web_fetch`. That matches `anthropic` (the Claude API) and a `gateway` (your own model gateway) in the `anthropic-messages` format. By comparison, `vertex` supports only `web_search`, and `bedrock` or a gateway in another format supports neither. Where a web tool is unsupported, the agent runs without it, no error appears, and the definition goes on listing it.

*Fast mode.* Foundry treats fast mode as a separate model, `claude-opus-5-5-fast`, which runs Claude Opus 5.5 in fast mode on every request at a price above the standard one. Setup has three parts. The model is deployed in Foundry under that name. Its ID goes into the server's settings file, and the change is applied:

```yaml
models:
  settings:
    claude-opus-5-5-fast: {}
```

Finally, each agent's model is set to `claude-opus-5-5-fast`, with `speed` (`Speed` in C# and Go) left out. The standard `claude-opus-5-5` model must not get the `fast_supported` setting, or every turn fails for agents that request fast mode.

*Other tools.* Custom tools, MCP tools, and worker-run tools work here as they do with every provider.

*Risk detection.* A team that intends to use risk detection should check `foundry` against the risk detection availability details before committing. Support for a feature can also vary by model and region, so Foundry's own documentation belongs in the same review.